**Scope of SEP-2484's conformance requirement**

SEP-2484, created on 2026-03-27, limits its conformance test requirement to one group of Model Context Protocol (MCP) proposals: Standards Track SEPs that introduce or modify observable protocol behavior. Observable here means that a conformant peer can detect the behavior. A proposal of another type, or a Standards Track proposal without such behavior, does not need a conformance scenario to reach `Final`.